Giving an organization's users the ability to make slide decks or designs in Claude Desktop on third-party (3P) takes an admin and two steps in order: switch on Artifacts, then switch on either Design or Slides, or the pair together. An organization can therefore enable one feature without the other. These controls sit under Organization settings > Desktop 3P > Capabilities, which is part of the Enterprise Admin Console.